If an account connected to Claude Tag can write to a data warehouse, then every member of each Slack channel where that access applies can have Claude write to it by asking. The same holds for anything the account can read. No individual member owns this access: it belongs to Claude's agent identity and is shared across those channels. The shared item is the connector's credential.